A developer building on Claude Managed Agents may want an agent's searches limited to certain sites, kept off others, or localized to a user's area. The field names match the Messages API: `allowed_domains` for permitted sites, `blocked_domains` for excluded ones and `user_location` for place. What differs is their home. For a managed agent, they are set inside the agent toolset, on its `web_search` entry.